**Claude Code compared with Money Forward's earlier coding tools**

Claude Code, Anthropic's coding tool, understood and navigated the full context across languages and repositories at Money Forward, according to Anthropic's case study on the Japanese financial software company. The engineering team already had experience with other AI coding tools. Those tools hit a wall when code needed to be migrated, because they only understood single projects within one IDE (integrated development environment).